`isDesktopExtensionDirectoryEnabled` and `isDesktopExtensionEnabled` are Enterprise policy controls for Claude Desktop that are configured at the user-machine level. Policy controls set at that level override the in-app desktop extension allowlist, the list that Owners and Primary Owners of Team and Enterprise plans use to manage access to extensions. Neither of the two may be set to "false", so that the allowlist can populate the available registry of extensions.